Samir's company keeps a local caching copy of its large repositories, and he wants Claude Code cloud sessions on his machines to pull code from it instead of from the distant git host.

The `checkout` lifecycle hook does this in a Claude Code self-hosted environment (public beta on Team and Enterprise plans). It is an executable named `checkout` in the directory passed to the runner with `--hooks-dir <path>`, and it runs in place of the runner's built-in clone and fetch. It suits cloning from a read-through mirror reached over HTTPS or SSH, which is Samir's case, seeding a working tree from an archive, or applying per-session git auth.

He should plan for how often it fires: once for each repository, each time the runner starts a session, including when a session resumes or is requeued.